Event logging comes first and action methods come last when a new Zoom Windows Meeting SDK feature is being tried out. Between the two, the developer confirms that events fire correctly. Action methods, meaning controller calls that change state such as `MuteAudio`, are then introduced one at a time. The Windows Meeting SDK guide in the Zoom plugin of anthropics/knowledge-work-plugins recommends this order under the heading "Test incrementally".